`stream.Enumerate()` is read last in a C# reconnect to a Claude Managed Agents session (beta), where `stream` is the result of `client.Beta.Sessions.Events.WithRawResponse.StreamStreaming(session.ID)`. The stream was opened at the start of the reconnect, but the client turns to it only after answering the waiting calls found in the history. While reading, it skips each event whose ID it has already handled. History events that had no `ProcessedAt` weren't counted as handled, so they aren't skipped.